**The `canUseTool` callback as the final permission step**

`canUseTool` is the callback that Claude Code calls at the sixth and last step of Claude Agent SDK permission evaluation. It decides any tool request that hooks, deny rules, ask rules, the permission mode and allow rules left unresolved. In `dontAsk` mode Claude Code skips this step and denies the tool, although an installed mod can still approve some such calls.